A reading specialist is preparing a sixth-grade lesson on a challenging article and considers swapping in a simplified version for her lowest group. She checks what Anthropic's `k12-lesson-differentiation` skill tells Claude to do in that position.

Rule R3 of its English language arts (ELA) reference, titled "Text access: same text, different scaffolds", keeps the article as it is. The rule reads: "All three tiers work with the same grade-level text. Text complexity is not adjusted — access to the text is." The reference calls this the foundational ELA differentiation principle.

Its reasoning is that handing below-level students an easier text closes off grade-level engagement instead of building toward it. Claude is told to scaffold how students reach the grade-level text. For the Below tier, that means supports such as chunked reading, pre-taught vocabulary and annotation guides.